Priya sells handmade candles online. She knows last month brought in $40,000, but she wants to see how much was left after wax, jars and wicks, and what share of sales that was.

The month-end-prep skill in Anthropic's small-business plugin uses five fields from the QuickBooks Profit and Loss report in its later steps. `TotalRevenue` is top-line revenue. `GrossProfit` is revenue minus COGS, the cost of goods sold. `TotalExpenses` is the operating expenses subtotal, and `NetIncome` is the bottom line. The fifth, `GrossProfitMargin`, is one that the skill tells Claude to compute:

```
GrossProfitMargin = GrossProfit / TotalRevenue
```

If Priya's `GrossProfit` is $16,000 on `TotalRevenue` of $40,000, the margin comes to 0.4, or 40 percent. That ratio answers her question about share, while `NetIncome` gives her the month's final result.